**What do I diff my sandbox Dockerfile against?**

*Upgrading self-hosted Claude Managed Agents on Kubernetes, custom sandbox image. I still have the archive we originally installed from. Use that as the baseline?*

Use the new release's archive. The file to compare with is `kubernetes/sandbox/Dockerfile` inside it, and the order is compare first, then rebuild and push your own sandbox image. Having a custom sandbox image adds this step to every upgrade, so repeat the comparison with each new archive. The reason to bother is that sessions can lack features or fail to start when they run on an outdated image. Do this work while the old release is still running.